**I gave up on forcing a tool call while thinking was on, because it always errored. Is that a permanent limit?**

The blanket error belongs to extended thinking. When a Claude API request has `thinking.type` set to `"enabled"` with a `budget_tokens` value, forced tool use returns an error, and that matches what you ran into.

Adaptive thinking, the mode chosen with `"adaptive"`, has no single rule here. What happens with forced tool use depends on the model. Switching modes therefore doesn't guarantee that forcing a tool works, and it doesn't mean that it fails either. Check the behavior of the exact model you plan to call, and include a forced tool request in the sample you test before moving traffic.